**No self-service undo for three setup steps**

An administrator who links the wrong organization, marks one as **Customer use** by mistake or accepts the terms too early has no way to reverse the action alone. That is how the Verification Portal works for Claude Platform companies finishing setup of the beta Enterprise Frontier Safeguards program. Preparation covers the risk: settle beforehand which organizations to link or create, how each one is really used and whether to accept, and read up on how getting access affects the linked organizations ahead of acceptance.